**Worked example: two database messages on a self-hosted Managed Agents server**

An operator runs self-hosted Claude Managed Agents on Docker Compose. Risk detection, the feature that checks agent sessions for risk, is absent from the console. Before restarting anything, she searches the log:

```bash
docker compose logs migrate cma-server
```

The startup log contains `the database has not applied`, which calls for running the database migration again. Her current shell has a `CMA_` variable exported, so she opens a clean terminal, because `docker compose up` should run only where no `ANTHROPIC_`, `CMA_`, `SSL_CERT_`, or proxy variables are set. She sets `COMPOSE_FILE` to the value that started the stack. Had the stack been started with `-f` options, she would repeat those. Then she runs two commands in order:

```bash
docker compose up -d
docker compose restart cma-server
```

The same message has other fixes on other deployments. On Kubernetes, applying the change runs the migration. On a server that uses neither Kubernetes nor Docker Compose, the operator runs `cma-server migrate` and restarts the servers.

Her colleague's deployment has a different problem. He runs `cma-server migrate` himself, and his startup log has `lacks privileges`. That text, like `could not be checked`, means that the database role the servers use needs privileges on the new tables. He sets `CMA_STORE__MIGRATE_GRANT_TO` to the servers' role, runs `cma-server migrate` as the role that owns the tables, and restarts the servers. On Kubernetes, the fix would be to put the role's name in `migrate.grantTo` in the values file and apply the change.